# Worked example: combining managed and user `autoMode` rules in Claude Code

Auto mode in Claude Code relies on a classifier to block or allow actions. With no `autoMode` key anywhere, the classifier works from its built-in rules alone. The key exists so that you can contribute rules of your own, for example to tell the classifier which buckets, repos and domains your organization trusts and end the blocking of routine internal operations. This example adds restrictions from two places.

An administrator writes the following in `managed-settings.json`:

```json
{
  "autoMode": {
    "soft_deny": ["$defaults", "Never run terraform apply"]
  }
}
```

The first entry, the literal string `"$defaults"`, preserves the built-in `soft_deny` rules. The second adds a rule against `terraform apply`, which an explicit request from the user can override.

A developer then adds a personal rule in `~/.claude/settings.json`:

```json
{
  "autoMode": {
    "soft_deny": ["$defaults", "Never run npm publish"]
  }
}
```

Both files define `soft_deny`, so Claude Code concatenates the entries from the two arrays. The `terraform apply` rule and the `npm publish` rule both end up in the combined array. User and managed settings are the two places where `autoMode` belongs.

Suppose the developer next wants to set another of the arrays. Besides `soft_deny`, the object holds `environment`, `allow` and `hard_deny`, each a list of rules written as prose, along with the Boolean `classifyAllShell`. The `"$defaults"` entry has to be repeated in each array that is set. Leaving it out of one means the custom rules can take the place of the built-in ones.